Where an answer about Claude data handling comes from depends on the arrangement in question. If the question is whether a product or feature is eligible for zero data retention (ZDR) right now, your contract terms or your Anthropic account representative have the most current information. If the question concerns HIPAA configuration requirements or Claude Enterprise under HIPAA, read the full HIPAA Implementation Guide at https://trust.anthropic.com/resources, the Anthropic Trust Center.